**Getting a 400 on some calls and a 404 on others when I pass `organization_id` to Get Plugin Version. Difference?**

The two codes point at different problems with `organization_id` on `GET /v1/organizations/plugins/{plugin_id}/versions/{version}`. A 400 comes back when the value has the wrong form, meaning it is neither an organization UUID nor an `org_`-prefixed ID. A 404 comes back when the organization is not a child of your key's parent organization, or when the Plugins API is not available there. That API is limited to Claude Enterprise organizations without HIPAA readiness enabled. Reading a child also takes a `read:org_audit` or `read:compliance_org_data` key created for all of the parent's linked organizations; other keys get a 404 for any organization but their own.